The close-management skill in Anthropic's finance plugin names six prerequisites for a 3-day month-end close. Recurring journal entries (depreciation, amortization and standard accruals) are automated. Reconciliation runs continuously during the month instead of all at month-end. Intercompany elimination is automated. Pre-close activities, such as cut-off and accrual estimates, are completed before month-end. The team is empowered, with clear ownership and minimal handoffs. Sub-systems are integrated in real time or near real time.